**Case narrative: from screenshots to a feed at a Claude Enterprise organization**

Every Friday, Ines opened the Analytics dashboard in claude.ai (https://claude.ai/analytics/activity) and read off the engagement and adoption figures for her operations update. The dashboard shows that data in the product with no code involved, and for a year-end slide or a quick look it served her well.

Then her manager asked for the figures in the company's own reporting database, one row per person per day. Ines looked at the programmatic option, the Claude Enterprise Analytics API, and found that its user activity data had that shape. For chat it reports conversations, messages, projects, files, and artifacts. It has metrics for Chat and Cowork unified, covering chat activity and Cowork sessions, as well as for Claude Code and other Claude products.

She could not enable the API herself, since that takes the organization's primary owner. Kofi held that role, and they did the setup on a call.

Kofi went to **Organization settings** in claude.ai and chose **API**, which opens https://claude.ai/admin-settings/api-access. He turned on the **Analytics API** toggle first. Further along, in the **Keys** section, he clicked **Create key** and typed the name "operations feed". He selected the `read:analytics` scope and clicked **Create**. When the secret appeared, he copied it into the company's secrets manager, where the reporting service would read it.

The result was an Analytics API key, the credential this API expects. Ines passed the project to a developer and kept the dashboard bookmarked for spot checks between reports.